Protecting the API budget of a deployed Chat SDK × Claude Managed Agents quickstart takes two layers. The first is authentication: a real session lookup that yields `null` for anonymous requests, after which `/api/chat` answers 401 on a `null` result or a thrown error. The demo as shipped never returns 401. The second layer limits spending by authenticated users, either with per-thread rate limiting in the message handler or an allowlist check on the resolved user ID. Both the lookup and the allowlist live in `getUser`, which the quickstart describes as the only thing between the public internet and that budget.